**I thought a customer-managed key could go on any workspace, including a zero data retention one. Is that right?**

Not any workspace. On Claude Platform, customer-managed encryption keys (CMEK) come with a data retention condition. You can attach a key only to a workspace that meets one of two requirements: it has **Standard data retention**, which is 30 days, or it uses Enterprise Frontier Safeguards (beta). For a workspace with zero data retention (ZDR), this is the rule that changes your plans, because a workspace that meets neither requirement can't take a key. Check each workspace's retention setup before deciding where your key will go.